The value of `x-mcp-header`, a property in an MCP tool parameter's schema, supplies the name portion of the HTTP header `Mcp-Param-{name}`. Model Context Protocol proposal SEP-2243 (created 2026-02-04, Final) defines this for the Streamable HTTP transport. Two mappings show the pattern:

| Annotation | Resulting header |
| - | - |
| `"x-mcp-header": "Region"` | `Mcp-Param-Region` |
| `"x-mcp-header": "TenantId"` | `Mcp-Param-TenantId` |

The server writes only the name portion, and the client builds the full header name from it. SEP-2243 is a historical record, so the current MCP specification governs.